Your project has its own linter, and the agent should be able to request it. In Claude Managed Agents (beta `managed-agents-2026-04-01`) you describe that tool while creating the agent with `POST /v1/agents`. Give it `"name": "run_linter"`, `"description": "Run the project linter on a file"`, an `input_schema` for its arguments, and `"permission_policy": {"type": "auto"}`. That policy lets a call stop and wait for approval; unattended runs should get `deny`, and blanket `allow` answers are never appropriate. When a call is allowed, you run the linter and send the result back. The entry goes in `tools`, marked `"type": "custom"`.